**A trigger eval script for Agent Skills**

A trigger eval script loops over a file of labeled queries, runs each one `RUNS` times, counts how often the Agent Skill was invoked, and outputs `query`, `should_trigger`, `triggers`, `runs` and `trigger_rate` per query. Scripting is worthwhile because 20 queries at 3 runs each come to 60 invocations. Stopping a run early, once the agent has consulted the skill or begun without it, can significantly cut time and cost if the client supports that. This bash version detects invocations in Claude Code; other clients need their own `check_triggered` logic.

```bash
#!/bin/bash
QUERIES_FILE="${1:?Usage: $0 <queries.json>}"
SKILL_NAME="my-skill"
RUNS=3

check_triggered() {
  local query="$1"
  claude -p "$query" --output-format json 2>/dev/null \
 | jq -e --arg skill "$SKILL_NAME" \
      'any(.messages[].content[]; .type == "tool_use" and .name == "Skill" and .input.skill == $skill)' \
      > /dev/null 2>&1
}

count=$(jq length "$QUERIES_FILE")
for i in $(seq 0 $((count - 1))); do
  query=$(jq -r ".[$i].query" "$QUERIES_FILE")
  should_trigger=$(jq -r ".[$i].should_trigger" "$QUERIES_FILE")
  triggers=0

  for run in $(seq 1 $RUNS); do
    check_triggered "$query" && triggers=$((triggers + 1))
  done

  jq -n \
    --arg query "$query" \
    --argjson should_trigger "$should_trigger" \
    --argjson triggers "$triggers" \
    --argjson runs "$RUNS" \
    '{query: $query, should_trigger: $should_trigger, triggers: $triggers, runs: $runs, trigger_rate: ($triggers / $runs)}'
done | jq -s '.'
```